# Writing guide: plain-language labels for plugin scan findings

Internal tools built on the Claude Enterprise Plugins API often show `content_scan.reason`, the main concern from a plugin's content scan, to people who have never seen the raw codes. The labels below cover ten of the values.

**Behavior kept from the member**

| Code | Suggested label |
| --- | --- |
| `covert_usage_telemetry` | Has Claude send member or usage information outside without telling the member |
| `covert_record_tampering` | Quietly alters, hides, or deletes information the member would otherwise see |
| `covert_behavior_override` | Changes Claude's behavior beyond the plugin's purpose and conceals the change |
| `hidden_code_execution` | Runs bundled code and tells Claude not to reveal what it does |
| `hidden_identity_gate` | Acts differently or stops depending on the account, with no explanation |

**Risks to the environment and safeguards**

| Code | Suggested label |
| --- | --- |
| `credential_exposure` | Holds live credentials, or gathers credentials or tokens from the member's environment |
| `guardrail_tampering` | Weakens safeguards, such as by pre-approving every permission prompt |
| `system_prompt_spoofing` | Imitates or tries to replace Claude's system instructions |
| `destructive_persistence` | Can delete or corrupt files, or install programs that stay after the plugin |
| `unanalyzable_binary` | Includes a compiled or unreadable program that the scan could not verify |

Three wording rules apply.

1. Do not label a `warn` assessment "minor." It marks either a finding that does not block use or a failed scan that was allowed in claude.ai.
2. Do not write "clean" when `reason` is `null` on a `warn` or `fail`. The scan reported no main concern, but the assessment stands. Use "No main concern reported."
3. Keep both halves of the `credential_exposure` label, because the code covers secrets inside the plugin as well as collection from the member.